# How to configure the agent toolset for a Managed Agent in PHP

In Claude Managed Agents, the agent toolset is an entry in the `tools` array that you pass to `$client->beta->agents->create()`. With PHP SDK 1.0.0 or later, build it in three steps. Older SDK versions need an extra `type:` argument on most `::with()` calls.

**1. Import the classes.** The toolset class, the tool config classes and the policy class all sit in the `Anthropic\Beta\Agents` namespace.

**2. Choose the default permission policy.** The toolset's `defaultConfig` argument takes a `BetaManagedAgentsAgentToolsetDefaultConfigParams` object. To use the `auto` policy, give it `permissionPolicy: BetaManagedAgentsAutoPolicy::with()`.

**3. Add per-tool settings.** The `configs` array holds settings for individual tools. Here it disables the two web tools, `web_fetch` and `web_search`.

```php
use Anthropic\Beta\Agents\BetaManagedAgentsAgentToolset20260401Params;
use Anthropic\Beta\Agents\BetaManagedAgentsAgentToolsetDefaultConfigParams;
use Anthropic\Beta\Agents\BetaManagedAgentsAutoPolicy;
use Anthropic\Beta\Agents\BetaManagedAgentsWebFetchToolConfigParams;
use Anthropic\Beta\Agents\BetaManagedAgentsWebSearchToolConfigParams;

$toolset = BetaManagedAgentsAgentToolset20260401Params::with(
    defaultConfig: BetaManagedAgentsAgentToolsetDefaultConfigParams::with(
        permissionPolicy: BetaManagedAgentsAutoPolicy::with(),
    ),
    configs: [
        BetaManagedAgentsWebFetchToolConfigParams::with(enabled: false),
        BetaManagedAgentsWebSearchToolConfigParams::with(enabled: false),
    ],
);

$agent = $client->beta->agents->create(
    name: 'Coding Assistant',
    model: 'claude-opus-5-6',
    system: 'You are a helpful coding assistant.',
    tools: [$toolset],
);
```

Change `enabled` to true on a web tool only if the job, as it was described, requires the web. An agent meant for general-purpose or open-ended work keeps both tools disabled.

Selecting `auto` also creates work for your application. Under that policy a tool call can stop and wait for your approval, and the loop that reads the session's event stream is the place where your code answers it.